**Before writing any policy logic for Inference hooks, I want a stub. Does it have to parse the transcript?**

It doesn't need to parse anything, but it does need to read the whole request body. With Inference hooks (Claude Enterprise organizations only), Anthropic sends your AI security server a `POST` whose transcript can run to megabytes, so the stub drains that body first. It then returns HTTP 200 with `Content-Type: application/json` and this body:

```json
{"action": "allow"}
```

That is the smallest working integration. Its weakness is that it accepts every request that reaches it, unsigned ones included, because nothing in it checks who the sender is. Add signature verification before you start enforcing verdicts.